Roughly 150 reasoning tokens since the last estimate, and no thinking text: that is what the following JSON from a Claude API stream reports for the content block at index 0.

```json
{"type":"content_block_delta","index":0,"delta":{"type":"thinking_delta","thinking":"","estimated_tokens":150}}
```

A parser finds the number by opening the `delta` object of the `content_block_delta` event and reading `estimated_tokens`, which is nested there and isn't a top-level field of the event. Events take on this extra field as part of a beta feature, switched on with the `thinking-token-count-2026-05-13` beta header.